A bookkeeper has paid for Claude Pro month after month and expects to keep using it all next year. Going through his own recurring charges, he wonders whether committing for longer would cost less than twelve separate payments.

The Claude Pro plan can be bought as an annual subscription. Instead of a monthly charge ($20 per month in the US, varying by region), the annual option is billed once yearly at a discounted rate, so he saves money in exchange for a single payment each year. To compare the two for his region, he can visit claude.ai/upgrade or check his mobile app store for current pricing. Price and plans remain subject to change at Anthropic's discretion.